**Should I reuse the old Helm chart's memory limit when rolling back?**

*Redeploying an earlier self-hosted Claude Managed Agents release on Kubernetes. The old chart's defaults worked before the upgrade, so I planned to keep them.*

Change the server memory limit first. The old chart caps the server at 4 GiB, and under that cap a session with a thread bigger than 512 MiB ends permanently.

Open the old server values file and set `server.resources.limits.memory` to whatever limit your server runs with today. Unless you changed it, that value is `6Gi`. If you did customize the limit, carry over your own number. Do this before stopping anything or running the old chart's `helm upgrade`.